# `inferenceGatewayAuthScheme: "auto"` (deprecated)

`inferenceGatewayAuthScheme` is the Claude Desktop configuration key for the gateway authentication scheme, and its default is `bearer`. Claude Desktop v1.40609.0 (2026-08-27) deprecated the value `"auto"`, which was accepted until October 7, 2026, 12:00 PM Pacific Time. Administrators either remove the key or write:

```
inferenceGatewayAuthScheme: "bearer"
```

After the cut-off, `"auto"` is reported as invalid and the default applies.